**Q: My Claude Code session was definitely in plan mode when I closed it. I resumed with no special flags and plan mode is gone. Where should I look?**

Look at your permission configuration. Two things can stop plan mode from coming back, whether you resume from the command line or with `/resume` inside a session:

* A deny rule that removes the `ExitPlanMode` tool
* The `permissions.denyInsteadOfPrompting` setting being on

On a terminal resume such as `claude --continue`, either one makes Claude Code start the session in the permission mode a new session would start in.

If you used `/resume`, also consider whether that conversation was already open earlier in the same run. In that case it continues in your current permission mode rather than plan mode.